**Following changes to how a user proves their identity**

Devices that can confirm a user's identity for sensitive actions are called trusted devices, and the Claude Compliance API activity feed follows them through three events. Enrollment is `trusted_device_enrolled`, removal from the account is `trusted_device_revoked`, and rotation of the identity-verification credential to a new key is `trusted_device_credential_rotated`. When a two-step verification method is added to an account, the feed shows `two_step_verification_method_added`; when one is taken off, it shows `two_step_verification_method_removed`. The endpoint that lists them is `GET /v1/compliance/activities`.

```
GET /v1/compliance/activities?activity_types[]=two_step_verification_method_removed
```